**Watching a subagent write live in Claude Managed Agents**

To follow a subagent's output while it is still working, open the stream for that subagent's session thread instead of relying on the session-level stream, which shows subagent text only after the whole turn is buffered. Thread streams take the same parameter that the session-level stream uses for live previews, `event_deltas`. With it, a coordinator's researcher or writer can be watched in real time. This per-thread delta streaming is part of the Claude Managed Agents beta (`managed-agents-2026-04-01`) and requires version 0.118.0 or later of the `anthropic` Python package.